A ferry-booking company runs three services against the Claude API: a Java billing backend, a PHP agent portal, and a Rust monitoring daemon. After a round of SDK updates, some of them stop reporting whether Anthropic has limited a travel agent's account.

Each service reads the agent's user profile, the record for an end customer, through its SDK's beta namespace. Some releases of that namespace add a user profiles beta to the `anthropic-beta` header by themselves, and responses then omit `enforcement_status` and `enforcement_actions`, which report restrictions and bans.

The non-beta call differs slightly by language. In Java, change `client.beta().userProfiles()` to `client.userProfiles()`. In PHP, change `$client->beta->userProfiles` to `$client->userProfiles`. In Rust, change `client.beta().user_profiles()` to `client.user_profiles()`. Any unrelated betas the services send can stay in the header.